**Questions about Anthropic's subagent coding benchmark on Claude Managed Agents**

**What ran?** Claude Opus 5.5 ran alone, and as an orchestrator at `medium` effort delegating to Claude Haiku 5.5 subagents at `medium`, with and without a delegation system prompt. The platform's own multiagent orchestration, type `multiagent_20261001`, handled delegation to a single predefined agent. Both inline agents and dynamic workflows were off. The 134 repository coding tasks were scored by tests that the agent couldn't see, across three runs of five attempts per task.

**What do the dollar figures cover?** They cover tokens at list prices, with 5-minute prompt caching. They exclude session runtime and the evaluation's extra safety check on tool calls. Adding that check back turns the 32% saving of the delegation-prompt setup, measured against Claude Opus 5.5 alone at `medium`, into 27%.

**Is the lower pass rate with subagents all real?** Part of it traces to evaluation rules. Attempts were voided as failures when the evaluation couldn't confirm that its safety checks saw every step, and this happened only with subagents: 72 of 2,010 attempts with the delegation prompt. That setup's headline gap was 4.2 percentage points. It became 1.7 once safety-stopped and voided attempts were excluded from both sides, and 3.6 when its share of the affected run was made again.

**Did subagents beat lowering effort?** The results show neither a win nor a loss. Splitting tasks between `low` and `medium` on Claude Opus 5.5 alone gives a calculated straight line of cost against pass rate. At equal cost, subagents sat 0.5 points over that line with the prompt and 1.1 over without it, and both intervals span zero.